Filtering a Claude Messages API stream for blocks whose type equals `tool_use` will skip web search calls. Such a call has `web_search` as its name and an identifier like `srvtoolu_014hJH82Qum7Td6UV8gDXThB`, the value from Anthropic's Claude Opus 5.6 example. The same string shows up again as `tool_use_id` on the following `web_search_tool_result` block, which ties the results to the call. The block type to match for the search itself is `server_tool_use`.